A team that set up only one side of its contract playbook in Anthropic's commercial-legal plugin can add the other later. A missing vendor-side playbook is built with `/commercial-legal:cold-start-interview --side sales`, and a missing customer-side playbook with `/commercial-legal:cold-start-interview --side purchasing`. To see whether integrations such as Slack or e-signature are available, the user runs `/commercial-legal:cold-start-interview --check-integrations`. To go through the interview again, the command is `/commercial-legal:cold-start-interview --redo`. All of these are flags on the cold-start-interview skill in the claude-for-legal repository.